A policy analyst for a city transport office has collected a dozen studies on bus lane design. They don't all agree, and some rest on thin data. Her director wants a single memo in Google Docs where each claim can be traced back and where shaky points are marked as shaky.

Automations.app's Google Docs Skills plugin, available in the Claude marketplace, has a skill for this called `google-docs-research-synthesis`. It synthesizes sources into a Google Docs research memo with evidence links and clear uncertainty. The evidence links answer the director's wish to trace claims to the studies behind them, and the clear statement of uncertainty answers the wish to see which points are less settled. Her studies serve as the sources, and the research memo is what the skill produces. It is one of 12 Google Docs skills in the plugin.